**I'm reading through the Vercel variant of Anthropic's self-hosted sandbox demos. If the queue hands the function a work item for the wrong environment, it still spins up a sandbox for it, right?**

No. The webhook function in that quickstart, `api/webhook.ts` in anthropics/claude-quickstarts under `managed-agents/self-hosted-sandboxes/vercel`, skips any work item whose environment is wrong, and it does the same for any item whose ID has the wrong shape. A work item here is an entry in the self-hosted environment's work queue, which the function drains each time Anthropic's `session.status_run_started` webhook arrives. A bad item is logged and skipped, so it cannot wedge the rest of the queue, and the function carries on with the remaining items.